**Effort, output limit and prompts on Claude Opus 5.6**

Effort testing is one of three tuning steps shared by all Messages API migrations to Claude Opus 5.6. Try several effort levels. Next, revisit your output token limit. Finally, review your prompts. No starting model is exempt from the three. For context on the first, the default effort on Claude Opus 5.6 is lower than on Claude Opus 5, Claude Opus 4.8 and Claude Opus 4.7.